**Q: Our signup worker is going to create user profiles on Claude Platform on AWS. What do I ask the AWS admin for?**

Ask for the user profile IAM actions on the principal that makes the calls. The calling principal, meaning the identity your worker runs as, needs them to create profiles.

On your side, point the worker at Claude Platform on AWS itself: use that platform's base URL and its authentication. The profiles, which attribute requests to your end customers, are then created in your organization on Claude Platform on AWS.

Account linking isn't part of the request, because profiles created in this organization need nothing linked first. One limit to plan around is that the enforcement fields on these profiles don't always report restrictions and bans.